With fallback credit, a Claude Platform beta for retrying a refused request on a fallback model, the retry can sometimes continue from the partial response that the refused request produced. Doing so when possible reduces cost in two ways. The fallback model writes only the rest of the answer, and server tools that had already finished are not billed again. The partial response is not free to resend, though: it is billed as normal input.